Pulling the full text of a particular document, running a Terms and Connectors (boolean) query, and summarizing what one statute, regulation or treatise says by itself are all tasks that Westlaw Deep Research is not meant to handle. For each of them, Claude is told to suggest the traditional search box on Westlaw instead. This guidance appears in the `cocounsel-legal:deep-research` skill of the CoCounsel Legal plugin in anthropics/claude-for-legal.